**What is a "parent organization" in Claude Enterprise?**

*I keep running into "parent" and "linked" organizations while setting up the Compliance API, and honestly I can't picture how they fit together.*

Each Claude Enterprise tenant has exactly one parent organization. It is the top-level container that centralizes identity. Linked organizations sit under it and come in two kinds. In claude.ai organizations, users chat and store content. In Claude Console organizations, users manage Claude API workloads. The structure matters for the Compliance API: with a key that covers the parent organization, the directory endpoints for organizations, users, roles, and groups return data from every linked organization of either kind.